**Q: We filled in the Bedrock base URL in the Enterprise Admin Console for Claude Desktop. Does Claude Code use it too, and what does that server get to see?**

Claude Code sends model requests to that address, as Claude Desktop does. The same goes for the matching field of another cloud provider.

Whoever runs the address receives developers' prompts and whatever signs each request. That can be a token from your **Helper script** or identity provider, a Google Cloud or Azure token, or an AWS signature and session token. It can come from a developer's own cloud sign-in.

Claude Code versions before 2.1.336 behave differently: they use the provider set on the computer, and they don't start if the computer sets none.